**Q: We have a large pile of deal documents to get through. Does Legora offer anything for that?**

The relevant capability in Legora's Claude Marketplace listing is due diligence. The listing describes it as follows: "Review transaction documents at volume and flag what needs a closer look." Two points are claimed there. The review handles transaction documents at volume, and it flags the items that deserve closer attention. Legora is listed as a legal work platform powered by Claude, and due diligence sits beside legal research, contract review and drafting among its stated uses. The description comes from the provider, and Anthropic does not warrant that provider content is accurate, complete, or error-free.